**When Claude asks for a tool, can I just run it and tack the result onto my message list? Or does Claude's request have to go in the history as well?**

Put Claude's response in first. In a traditional tool calling loop with the Claude API, a `stop_reason` of `"tool_use"` means Claude wants the application to execute one or more tools. The loop appends the assistant's full response to the conversation, and only then runs the tools and adds their results. With the Anthropic Python SDK:

```python
if response.stop_reason == "tool_use":
    messages.append({"role": "assistant", "content": response.content})
    # then run the tools and append their results
```

Pass all of `response.content`, which can hold text as well as tool use blocks. The resulting order is the assistant message, then a user message carrying the tool results, then the next API call.